At a marketing agency, the operations lead keeps emailing new hires to change the effort setting to medium when they first open Claude Desktop on 3P (third-party). The managed-configuration key `defaultModelEffort` ("Default model effort", an enum, since version 2.110.0) replaces the email. It sets the effort level that the default model starts at, instead of Anthropic's recommended level. It accepts `low`, `medium`, `high`, `xhigh`, or `max`.

```json
{
  "inferenceModels": ["claude-sonnet-5", "claude-opus-4-8"],
  "defaultModelEffort": "medium"
}
```

The default model is the first one listed in `inferenceModels`, here `claude-sonnet-5`. Without `inferenceModels`, it is the first model in the picker.

A user's own effort choice for that model still applies unless `alwaysStartWithDefaultModel` is on. In Code, the `CLAUDE_CODE_EFFORT_LEVEL` environment variable or `effortLevel` in Claude Code's settings takes priority. A level that the model does not offer becomes the nearest lower one, or its lowest if none is lower.